The Messages API supports fast mode, Claude's option for higher output tokens per second, on all five platforms that list the feature:

- Claude API
- Claude Models on Google Cloud (Anthropic managed)
- Claude Models on Google Cloud (Google managed)
- Microsoft Foundry (hosted on Azure)
- Microsoft Foundry (hosted on Anthropic)

No two of them support the same set of models. Azure-hosted Foundry lists only Claude Opus 5.5, for instance, while the Anthropic managed Google Cloud platform lists four models.